Kwame's script reads the first result object from a resumed `claude -p` run and shows it to users. After he tells Claude Code to discard a paused call whose tool has vanished, users see a blank answer, even though the process exited cleanly.

His parser stops too early. The paused call was deferred by a `PreToolUse` hook returning `"defer"`. When a run drops an unavailable deferred call, by resuming with a prompt and `CLAUDE_CODE_DROP_UNAVAILABLE_DEFERRED_TOOL` set to `1`, it writes two results. The first has `stop_reason: "tool_deferred_unavailable"` and an empty `result` field. The second carries Claude's answer, which is the one Kwame should display. The run exits with code 0 unless that answer is an error.

His error handling needs one more case: with the variable set and no prompt sent, the run still drops the call but exits with code 1.